**Round-0 diagnostic: a three-item checklist**

The round-0 diagnostic precedes all spending on the model × effort grid in an eval-driven Claude cost-reduction search. That grid holds model tiers in rows and effort levels in columns. The diagnostic collects three workload signals:

1. Output-token share, read from transcripts of the baseline repeats.
2. Turns per task, read from those same transcripts.
3. Effort sensitivity, bought with one or two cheap cells on the old model at a different effort.

The baseline repeats have already been run to establish the noise bar, so only the third signal needs new runs.